# Decision guide: report it or leave it, when reviewing the Anthropic SDK for PHP

These questions follow REVIEW.md in the anthropics/anthropic-sdk-php repository, where "Important" marks an issue reported alongside functional bugs.

**Does the change add a runtime check of an API response (a model's tool input counts), or a runtime type check of input the caller's types cover?** Ask whether the code could go on without it. If so, report it as Important, unless it is one of these:

- a null check on an optional value
- a check on a value that decides a security or permission question
- a tool runner parsing a model's tool input into the tool's declared type
- a read into an error body that may not be an object, where the read would otherwise throw; the fields it reads still pass through as-is

A clearer error for a value that would fail anyway does not justify the check, nor does idiom or robustness.

**Is such a check, or client-side validation, absent?** Do not report it or suggest adding it. The two exceptions are the security or permission value and the error-body read described above.

**Is it an `assert()`?** Leave it when its only job is narrowing a type for PHPStan on a value the code already guarantees.

**Is it an `@internal` helper class in the file of its only user?** Leave it, unless it names a class from an optional package.

**Is it a comment?** Report it when it restates the code, or when it runs past three lines on a symbol that is not public.

**Is the concern what an application can do to its own process, credentials or telemetry?** Do not report it.